Expect downtime when swapping an upgraded self-hosted Claude Managed Agents deployment for its previous release, regardless of whether it runs on Docker Compose or Kubernetes. Activity winds down in stages before anything is replaced: clients are stopped, sessions in progress are given the chance to finish where possible, and workers launched by the operator are shut down after that. These stages are the start of the redeploy method of rolling back.